**Porting note: rules to preserve when moving a compaction loop out of Python**

A Python service keeps recent turns after threshold compaction, the beta Messages API feature (`compact-2026-01-12`) that pauses, when `pause_after_compaction` is set, after summarizing older context into a `compaction` block. Whether the rewrite is in Go, C#, Java or PHP, these behaviors have to survive.

**Detection goes by block type.** Scan the response content for a block whose `type` is `"compaction"`. The stop reason is unreliable on its own, since it reads `"refusal"` when the summary was blocked.

**History is replaced conditionally.** The Python guard is:

```python
if compaction_block is not None and compaction_block.content is not None:
```

A block with null content means no summary exists. In that situation the request continues with the full history and nothing is discarded.

**Old thinking cannot simply be copied forward.** Thinking blocks in the kept turns were generated against the complete conversation. After a summary replaces that conversation, they fail the prefix check on models with preserved thinking, which can produce a 400 error. Either strip `thinking` and `redacted_thinking` blocks in code, or let the API discard them by sending the `thinking-binding-controls-2026-08-01` beta header and setting this option to `"drop_block"` in the thinking block binding settings:

| SDK | Option name |
|---|---|
| Python | `prefix_mismatch_behavior` |
| Java, PHP | `prefixMismatchBehavior` |
| C#, Go | `PrefixMismatchBehavior` |

Check the model before relying on the option. For Claude Sonnet 5.5 and Claude Haiku 5.5, it takes effect only together with `thinking: {"type": "adaptive"}`; under another thinking setting, the ported code must strip the blocks itself.